Lasting exclusion from a Claude Enterprise organization takes more than the Admin API's beta sign-out, after which a member can simply sign in again. If single sign-on is required, turning off the person's identity provider account blocks fresh sign-ins, although their name stays on the member list. Taking the name off that list means removing the member. Do that while the identity provider account is still live, and the next sign-in may restore them through automatic provisioning.